**Keeping Claude Code signed in across dev container rebuilds**

*What goes in devcontainer.json so my Claude Code login survives a rebuild?*

Two settings do it: a named volume mounted at `~/.claude`, and the `CLAUDE_CONFIG_DIR` environment variable set to that same path, which makes Claude Code write `.claude.json` inside the volume. For a container whose `remoteUser` is `node`:

```json
"mounts": [
  "source=claude-code-config,target=/home/node/.claude,type=volume"
],
"containerEnv": {
  "CLAUDE_CONFIG_DIR": "/home/node/.claude"
}
```

If your `remoteUser` is a different account, swap `/home/node` for that user's home directory in both lines. When your file already has a `containerEnv` object, put `CLAUDE_CONFIG_DIR` into it instead of declaring a second `containerEnv`.